**Do the agents doing the defending need Zero Trust controls too, or only the business-facing ones?**

They need them too. Anthropic's Zero Trust for AI agents guide notes that Agentic SOAR, the adaptive next generation of Security Orchestration, Automation, and Response platforms, is powerful and can have a significant blast radius. Organizations should not blindly trust defensive automation any more than other autonomous systems. The guide applies three principles: verified integrity, limited blast radius and clear escalation paths. It adds that defensive agent actions should be logged, traced and reviewed like any other agent activity, which ensures accountability and allows defensive capabilities to improve over time.